**Registration report for a video on-demand channel in Zoom Events**

Getting the registration report for a video on-demand (VOD) channel in the Zoom Events API takes a hub ID and a channel ID rather than an event ID: `GET /zoom_events/hubs/{hubId}/vod_channels/{channelId}/reports/registrations`. Of the seven operations under the Reports tag, only this one is scoped to a hub. The Zoom plugin for Claude records its operation ID as `VodChannelReigistration`, with the letters "Reig" where "Reg" would be expected.